**Q: Don't I need a Claude Pro subscription or a company login to get badges on Claude Academy? I only have my personal account and I'm not paying for anything.**

Neither is required. A free Claude account is enough to sign in to Claude Academy, Anthropic's free learning site for courses and tutorials on AI and Claude, and a personal account works fine. You don't need a paid plan, and you don't need a work account.

What the sign-in gives you is two things: your course progress is saved, and you can earn completion badges. The catalog itself can be browsed without signing in.